**Does using per-customer URLs for a Claude directory connector affect authentication? I figured a listing is a listing.**

It does affect it. When you list an MCP server in Anthropic's connector directory with a URL pattern such as `{tenant}.mcp.example.com`, so that each user enters their own server URL when connecting, that choice limits the authentication options available to the server. Check that the authentication type you plan to use works for servers with per-customer URLs before you submit, instead of assuming every option for directory connectors applies.

Authentication isn't the only difference. A URL-pattern listing can be published only once it has the **Verified** label, and Claude doesn't transfer files for it.